A Model Context Protocol (MCP) server that can send log messages to its client signals this with one key in its capabilities object, `ServerCapabilities`. Implementers should know that SEP-2577 deprecated this capability as of protocol version 2026-07-28, although the specification keeps it for no less than twelve months. The key is `logging`, it is optional, and its smallest valid form looks like this:

```json
{ "logging": {} }
```